**I assumed I could pass a page number or offset when listing organization members through the Claude API. How do I jump to page 2?**

The List Users endpoint (`GET /v1/organizations/users`) doesn't take page numbers or offsets. It uses cursor pagination, where you name an object by its ID and ask for the results next to it.

Two optional query parameters act as cursors. With `after_id`, you get the page of results immediately after the object you name. With `before_id`, you get the page immediately before it. To reach the second page, request the first one and send its `last_id` value as `after_id`:

```bash
curl "https://api.anthropic.com/v1/organizations/users?after_id=user_01WxYzAbCdEfGhJkMnPqRsTu" \
    -H 'anthropic-version: 2026-10-21' \
    -H "Authorization: Bearer $ANTHROPIC_API_KEY"
```